# Design note: a wrapper around the Claude API's Remove User call

An internal admin tool needs one function that removes an organization member through the Claude API and reports the outcome to its caller. The function wraps Remove User, a beta organization endpoint reached at `DELETE /v1/organizations/users/{user_id}`. Four decisions shape it.

**Success is recognized by status and type.** The wrapper accepts a call as successful when the status is 200 and the body's `type` equals `"user_deleted"`. That field states the deleted object type, and for a User it never takes another value.

**The wrapper returns `user_id`.** The success body holds the User's ID twice, once in `user_id` and once in `id`. The two always match, but `id` is deprecated and `user_id` is its replacement. Exposing only `user_id` keeps the rest of the tool from depending on the deprecated name.

**Failures are keyed on the error code.** Errors particular to this endpoint are named in the response body at `error.details.error_code`. Branching on HTTP status alone would lose information, since `api_key_requester_unconfirmed` and `sandbox_egress_restricted` are both delivered with status 403. The wrapper therefore passes the status and the code to its caller as a pair, and the tool can show a separate message for each code.

**A default branch handles everything else.** Any Claude API method can return the general HTTP errors in addition to its own codes. When the wrapper does not recognize a code, it hands back the status and the full body unchanged.